**`plugin.json` in a plugin fetched through a marketplace**

`.claude-plugin/plugin.json` is a Claude Code plugin's own manifest file. When a plugin fetched through a marketplace includes it, Claude Code treats that file as the manifest, rather than the plugin's entry in `marketplace.json`. Four fields should then be declared in `plugin.json` instead of in the marketplace entry: `mcpServers`, `lspServers`, `userConfig`, and `channels`.